Six phrases are declared as triggers for one skill in the partner-built Zoom plugin for Claude: "cobrowse", "co-browse", "collaborative browsing", "agent assist", "customer support screen share" and "zoom cobrowse". All of them point to a reference on the Zoom Cobrowse SDK whose front matter also carries the setting `user-invocable: false`. That skill, kept in Anthropic's knowledge-work-plugins GitHub repository, is zoom-cobrowse-sdk.